`include_inherited` is an optional boolean query parameter of the beta Claude Tag List Slack Channels endpoint, `GET /v1/organizations/claude_tag/slack_channels`, in the Claude API. Sending `false` and omitting the parameter have the same result: each channel's `settings` object holds what that channel itself stores. The settings levels above the channel are taken into account only when the parameter is `true`.